**Shape problem or token problem?**

Two complaints about Claude API responses call for different features. In the first, a program that parses product data needs every reply to match a set layout. Giving Claude a JSON schema that the response must follow solves it, and the feature is structured outputs. In the second, a team is willing to accept less thorough answers in exchange for using tokens more efficiently. The Claude Platform control over how many tokens Claude spends on a response is effort.